**Five identifiers to search for when type checks fail on 1.x**

Running `pyright` or `mypy` after installing the `anthropic` Python SDK 1.x flags nearly all missed edits, and some of them are plain name swaps. Transport and proxy types now come from the `httpx2` package, which affects `Transport`, `AsyncTransport` and `ProxiesTypes`. The constant once called `READ_MAX_BYTES` is `DEFAULT_MAX_FILE_BYTES`. For the beta block parameter type `BetaBase64PDFBlockParam`, the replacement is `BetaRequestDocumentBlockParam`.

```bash
grep -rnE "BetaBase64PDFBlockParam|Transport|ProxiesTypes|READ_MAX_BYTES" src/
```